A freelance developer watches his usage closely and wants Claude Code's multi-agent jobs to stay modest. A colleague says hers already aim small without any configuration, and he wonders why his don't.

The difference can come from the default of `workflowSizeGuideline`, the Claude Code setting for how many agents Claude aims to use in the dynamic workflows it writes. The default is `"medium"`, which asks for fewer than 10 agents. It is `"small"`, fewer than 5 agents, for someone signed in on a Pro plan with Claude Code v2.1.271 or later.

To bound what a workflow spends, he can choose `"small"` explicitly in any settings file:

```json
{
  "workflowSizeGuideline": "small"
}
```

Claude Code passes this to Claude as advice rather than an enforced cap, so it is a target and not a hard spending limit.